**Worked example: a feature with "suggested" titles**

Suppose a team with no review framework of its own runs the launch-review skill from the product-legal plugin of Anthropic's claude-for-legal repository. The PRD (product requirements document) describes "suggested" document titles for existing users in existing markets, produced by a new vendor's feature through a backend change.

The skill has Claude begin in plain English: what the feature does, who uses it (existing users here, not new users or a new segment), what is new versus an extension of reviewed work, and whether there are new data, vendors, claims or jurisdictions. The vendor is new.

AI detection comes next, before the framework walk. The PRD never says "AI", but "suggested" is one of the skill's tells, along with "intelligent", "automated", "personalized" and "generated". AI-powered vendor features are on its list, as are third-party or internally built models, automated scoring or classification, generative content, recommendations and predictions. Claude is told to flag the component and run `/ai-governance-legal:use-case-triage [feature]` alongside the walk, so a vague PRD cannot cause the AI review to be skipped.

The first six categories of the 8-category default then sort as follows:

1. Contractual commitments applies, because the change is customer-facing; check ToS, SLA and marketing promises.
2. Privacy (new collection, purpose or sharing) is skipped only if no data changes.
3. Security applies, since the launch is not UI-only; check attack surface, data at rest and access patterns.
4. IP is skipped only with no new dependencies and no user-generated content; it covers third-party code or content, open-source licenses and infringing outputs.
5. Third-party applies, given the new vendor.
6. Regulatory is skipped if users, sectors and jurisdictions all match the existing product.